Keeping Claude's searches and page fetches on chosen hosts works the same way for an AWS-based developer whichever Claude model is in use, and either API can do it. A direct Messages API call can carry the domain list with Available status, while an agent built with Managed Agents can carry it in Beta. The platform offering both routes is Claude Platform on AWS, and the tools being limited are `web_search` and `web_fetch`, by way of `allowed_domains` or `blocked_domains`.